**I figured Claude's `count_tokens` endpoint remembers my previous call, so sending the edited version would show me the change. It just gives a total. Am I missing a diff option?**

The Claude API's `count_tokens` endpoint is stateless, so it keeps nothing from your earlier call. To get the difference between two versions of a file, count each one separately and subtract. In the Anthropic Python SDK:

```python
from anthropic import Anthropic

client = Anthropic()
def count(text: str) -> int:
    return client.messages.count_tokens(
        model="claude-opus-5-6",
        messages=[{"role": "user", "content": text}],
    ).input_tokens

old = open("prompt_v1.md").read()
new = open("prompt_v2.md").read()
print(count(new) - count(old))
```

Use your inference model's ID for both calls, as counts are model-specific. A negative result means the new version is smaller.